**Q: How does Claude ask CAISey about an account, such as a trust, instead of a household?**

A: It puts the word "account" after the account's name. The `ask-caisey.md` rules in Anthropic's Claude for Financial Advisors plugin give this example: "the Vasquez Family Revocable Trust account". The file explains why the word matters: without it, CAISey, CAIS's assistant, searches its households for the name and finds none. A question that named only "the Vasquez Family Revocable Trust" would therefore be matched against households and come up empty, so the rules have Claude add the word whenever it names an account.